Text alerts for a snow-plowing dispatch service are supposed to go out when an agent finishes planning the night's shifts. The developer copied the condition from the live dashboard, which works, into the webhook receiver. The webhooks arrive, but no alert is ever sent.

The copied string is the cause. Claude Managed Agents (beta) keeps webhook event types separate from the event types on the session event stream, and some names differ between the two sets. The dashboard reads the stream, where the event is called `session.status_idle`. Webhooks name it `session.status_idled`, with a final "d". The receiver needs to compare against `session.status_idled`, while the dashboard keeps `session.status_idle`. Since this pair is one example of names that differ, any other string moved from stream code to webhook code should be checked against the webhook event types.